**What's the URL for archiving an MCP tunnel certificate through the Admin API?**

On the Claude Admin API, the Archive Tunnel Certificate endpoint is:

```
POST /v1/organizations/tunnels/{tunnel_id}/certificates/{certificate_id}/archive
```

Replace `{tunnel_id}` with the ID of the Tunnel and `{certificate_id}` with the ID of the Tunnel Certificate you want to archive. Two cautions apply before you build on it. The endpoint is in beta, so requests carry an `anthropic-beta` header. It is also deprecated: `/v1/tunnels` on the Claude API supersedes it, and the Admin API version will be removed after a migration window. If you are starting fresh, use `/v1/tunnels`.